Curators at a science museum want cloud sessions grouped by exhibition. Filtering by project fails for two exhibitions: one is a classic project, and the other has accumulated more than 5,000 sessions.

Both cases are outside what `project_ids[]` can handle on the Claude Compliance API's remote session list, since the filter takes only projects in the new projects experience, up to 5,000 sessions in total. Each remote session names its project in `claude_project_id`, so the developer calls `GET /v1/compliance/apps/sessions/remote` without `project_ids[]`, follows `next_page` until it is `null`, and matches in Python:

```python
def sessions_in_projects(sessions, wanted_project_ids):
    return [s for s in sessions
            if s.get("claude_project_id") in wanted_project_ids]
```

One limit remains: the list without `project_ids[]` leaves out some sessions. The totals for these two exhibitions may therefore be incomplete, and the report labels them that way.